The cold-start-interview skill in Anthropic's `regulatory-legal` plugin (`claude-for-legal` repository) caps each turn of the setup interview at 2-3 answerable prompts. Subparts count toward the cap, so one question with 5 subparts is treated as 5 questions. The skill's test is whether the user can answer without scrolling; if the questions do not fit on one screen, there are too many. Where possible, it prefers structured tap-through questions, which need neither scrolling nor typing.